# Missing `user.id`, `custom_id`, and refusal categories in exported traces

When spans delivered to a Claude API OpenTelemetry destination lack `user.id`, batch requests' `custom_id`, and refusal categories, one cause lies at the organization level. The same cause limits destinations to metadata whichever content mode (Metadata only or Full content) they use, so prompts and responses stay out too. Spans from the Anthropic SDK keep their usual behavior. This pattern is what happens when an organization has a HIPAA or FERPA data-handling restriction with Anthropic.